"Claude with Amazon Bedrock" is a course on Claude Academy, Anthropic's learning site at academy.claude.com. It opens with an introduction that gives an overview of Claude models. Eight topic modules follow in this order: Working with the API, Prompt evaluations, Prompt engineering, Tool use, Retrieval Augmented Generation, Features of Claude, Model Context Protocol and Agents.